**Q: We have the runner egress rule on, and a few Claude Code self-hosted runners need to register directly with Anthropic. What do I have to open for them? We're partly on Kubernetes.**

A runner that registers directly skips the self-hosted Agent Proxy for its registration and its own Anthropic calls, so the egress rule needs an addition for it. Allow the Anthropic API's inbound addresses on port 443, and add a hosts entry for `api.anthropic.com`. On Kubernetes, apply the `claude-runner-direct-api` policy and give those runners the policy's `direct-api` label. Be aware that while this access is open, sessions on those runners can also reach the Anthropic API without passing through the proxy.